**Five mistaken beliefs about Claude in Microsoft Foundry**

**"Foundry has its own response schema."** It does not. API responses from Claude in Microsoft Foundry follow the standard Claude API response format, and the `usage` object is included.

**"Every hosting limitation shows up as an error."** One limitation is silent. Foundry deployments are hosted either on Azure or on Anthropic, and those hosted on Azure replace images from MCP tools with text without returning an error. A successful status therefore does not show that an MCP tool's image came through as an image.

**"The `fallbacks` parameter works once the deployment is hosted on Anthropic."** Server-side fallback, which that parameter controls, is unsupported on Foundry as a whole. The client-side fallback pattern replaces it. Signing in with Claude and the user profile endpoints at `/v1/user_profiles` are also unsupported on Foundry. For the first, create the app in an organization on the first-party Claude API. For the second, create the profiles on the Claude API.

**"Zero data retention and HIPAA readiness come with every subscription."** Both are arrangements that a customer requests. Legacy zero data retention (Legacy ZDR) is open to eligible customers and is subject to Anthropic's approval. HIPAA readiness is meant for organizations that handle protected health information (PHI), and Claude in Microsoft Foundry is an eligible service for those that meet the requirements.

**"Anthropic's deprecation dates do not apply on Foundry."** The dates on Anthropic's Model deprecations page, which also defines lifecycle terms such as Deprecated and Retired, apply to Microsoft Foundry. The exception is a model for which Foundry has its own date, and the Deprecation history gives the date in that case.